**Searching, consulting and acting in a single turn**

An agent on the Claude API may need to look something up, get strategic guidance and then run one of the developer's own tools. These steps can all happen within one turn when web search, the custom tools and the beta advisor tool are declared together in `tools`. The executor model, which does the task, might run a search, consult the stronger advisor model, and let the resulting plan shape its following tool choices. The advisor entry uses type `advisor_20260301` and the beta header `advisor-tool-2026-03-01`.